**Q: We feed Claude Opus 4.8 engineering diagrams and captures of our web app. Worth moving that vision pipeline to Claude Fable 5?**

Your inputs fall where vision improved. Claude Fable 5 interprets dense technical images, web applications and detailed screenshots with substantially higher accuracy than Claude Opus 4.8. Packed engineering diagrams fit the first category, and your app captures fit the other two.

Output length can move in your favor too, because Claude Fable 5 often reaches that accuracy while using fewer output tokens. The reduction happens often, not on every request, so compare token counts for the two models on a batch of your own images before you plan around it.